The dependency graph skill in GrowthBook Skills, a Claude marketplace plugin, traces three kinds of relationship for a feature flag: its prerequisites, its reverse dependencies and its linked experiments. According to the listing, this is done to assess blast radius, meaning what else a change could affect, before the change is made. Flag dependencies can be visualized with:

```
/growthbook:flag-graph
```